A pricing lead at a project-management software company wants to move the reporting feature into the premium plan. The website has described reporting as part of every subscription, and he asks whether legal will care.

The launch review framework in Anthropic's `product-legal` plugin (the Eight-Category Launch Review Framework, in anthropics/claude-for-legal) names this very case. Under contractual commitments, the category that asks whether a launch conflicts with any customer-facing promise, it lists three common findings:

- A new feature contradicts a Terms of Service (ToS) restriction.
- A new dependency has implications for a service-level agreement (SLA).
- A feature marketed as "included" moves to a paid tier.

His plan matches the third, which arises because marketing materials are among the promises the category checks. Whether the finding is "Needs work" or a "Blocker" depends on the applicable jurisdictions, sector regimes and his company's own calibration.